**I skimmed the code review example for multi-component commands in plugin-dev, and I think it just hands the file to an agent. Is that all it does?**

The agent is only one of four parts. In the plugin-dev plugin's command-development reference, the example takes the file as `@$1` (a file reference to the first argument) and combines static analysis by a script, deep review by an agent, a best-practices check by a skill and a documentation template. `${CLAUDE_PLUGIN_ROOT}` resolves to the plugin directory's absolute path.

```markdown
---
description: Comprehensive code review workflow
argument-hint: [file-path]
---

File to review: @$1

Execute comprehensive review:

1. **Static Analysis** (via plugin scripts)
   !`node ${CLAUDE_PLUGIN_ROOT}/scripts/lint.js $1`

2. **Deep Review** (via plugin agent)
   Launch the code-reviewer agent for detailed analysis.

3. **Best Practices** (via plugin skill)
   Use the code-standards skill to ensure compliance.

4. **Documentation** (via plugin template)
   Template: @${CLAUDE_PLUGIN_ROOT}/templates/review-report.md

Generate final report combining all outputs.
```

The last line has Claude merge all four outputs into one final report.